A housing clinic professor has just finished answering setup questions for a new tool and is staring at the screen, unsure what to try first or what it can even do. The cold-start-interview skill in the legal-clinic plugin of Anthropic's claude-for-legal GitHub repository plans for this moment. Once Claude has written the clinic's practice profile (the configuration the other skills read), the skill tells it to ask, "Want to see what I can help with?" and, on a yes, to show a specific list of what the plugin does best instead of a generic template. The skill says this single offer fixes two problems together: the supervisor not knowing where to begin, and not knowing the plugin's abilities. If the professor already named a concrete first task during the interview, Claude is told to skip the offer.